**Checking tool result formatting after a Claude API error**

Tool results sent to Claude follow formatting requirements. They answer every tool call, they appear in the `user` message right after the assistant's `tool_use` message with nothing in between, and they lead that message's content ahead of any text. A developer who writes the tool loop by hand should go back over the formatting of the `tool_result` blocks upon seeing an error such as "tool_use ids were found without tool_result blocks immediately after".